# The Feature Development Plugin: Purpose and Design

The Feature Development Plugin is kept at `plugins/feature-dev` in `claude-plugins-official`, the GitHub repository that holds Anthropic's own plugins for Claude. It supplies a structured workflow of seven phases for building new features. Within that workflow, specialized agents take on three kinds of work: exploring the codebase, designing the architecture and reviewing quality.

## The idea behind it

The plugin starts from the view that building a feature requires more than writing code. Its README names four practices, each tied to a moment in the work:

- **Understand the codebase** before making changes.
- **Ask questions** to clarify requirements that are ambiguous.
- **Design thoughtfully** before implementing.
- **Review for quality** after building.

These practices are embedded in the workflow itself. The plugin does not jump straight into code. It leads the user through learning the codebase, answering clarifying questions, settling an architecture and checking quality. The README claims that the result is better-designed features that integrate with the code already in place.

## The opening phases

The workflow, which runs through the `/feature-dev` command, begins with these four of its seven phases:

| Phase | Name | Goal |
|---|---|---|
| 1 | Discovery | Understand what needs to be built |
| 2 | Codebase Exploration | Understand relevant existing code and patterns |
| 3 | Clarifying Questions | Fill in gaps and resolve all ambiguities |
| 4 | Architecture Design | Design multiple implementation approaches |

Implementation, Quality Review and Summary follow as Phases 5, 6 and 7, so four phases of understanding and design come before the feature is built.